The Claude Partner Network reseller program includes a feature that Anthropic calls simple invoicing. Partners in the program sell Claude directly to their customers through one contract and one invoice, in their local currency. This follows from the reseller role, in which the partner holds the commercial relationship with the customer. The program launched in Japan and Korea.